**Who decides the next step**

Diego, a platform engineer, needs to move work out of his main Claude Code conversation. Some days that means an open-ended bug hunt where each finding changes the next question. Other days it means a large sweep across a whole codebase.

Claude Code has two features that work outside the main conversation, and they differ in who controls the sequence. With subagents, which are workers Claude spawns, Claude decides turn by turn what runs next, and each subagent returns a summary to the conversation that spawned it. With a dynamic workflow, Claude writes a script, and the script decides what runs. It runs many subagents in the background and returns one result.

For the bug hunt, Diego relies on subagents so Claude can pick each step after reading a summary. For the sweep, he asks for a workflow in his prompt.